**Final summary of the clinical-trial-protocol skill**

The final summary is the completion message at the end of the full workflow of the clinical-trial-protocol skill (Anthropic's anthropics/healthcare repository). It lists the intervention name, type (device or drug) and indication; the protocol details (design, sample size, endpoints, duration); all completed steps; the location of the final file, `waypoints/protocol_complete.md`; and the waypoint files, the saved progress files, for reference. It also carries disclaimers that an FDA Pre-Submission, biostatistician review and IRB approval are required.